**Do I need a customer's OAuth token for every request that bills them?**

*I'm new to Linked billing. All our Claude API calls come from our own back end, and juggling tokens per customer sounds painful.*

You don't need the token by default. Linked billing, part of the Claude Platform OAuth beta, lets your operator service account bill any linked customer on its own. The request names the customer's user profile and sets `bill_to: "user_profile"` in `billing_policy`. Anthropic calls this default operator-only authentication. It doesn't depend on the customer's access token, so billing continues after that token expires. Per-customer tokens are meant for code that you don't fully control, such as an agent's sandbox or a single-tenant deployment. Claude Platform OAuth is prerelease software, and its behavior can change during the beta.